Before recommending a research add-on to faculty, a university librarian wants to know precisely which tools it would bring to Claude. A short tagline will not do for her guide; she needs the names as written.

The alphaXiv listing in the Claude marketplace, which offers search and full-text access over arXiv pre-prints, names six tools:

```
answer_pdf_queries
get_paper_content
read_files_from_github
embedding_similarity_search
full_text_papers_search
agentic_paper_retrieval
```

The listing gives these names under the heading "Tools" and adds no separate description for each one. It does say of alphaXiv as a whole that it supplies fast retrieval, both keyword and embedding search, across the millions of papers in the arXiv corpus. The librarian copies the six names into her guide, along with the address claude.com/marketplace/plugins/alphaxiv.